# Decision Guide: Meeting SDK, UI Toolkit or Raw Video SDK

This guide follows the advice of the `ui-toolkit/web` skill in the partner-built Zoom plugin for Claude (repository `anthropics/knowledge-work-plugins`). It helps a developer decide whether the Zoom Video SDK UI Toolkit suits a web video project.

**First question: is the Video SDK settled as the product?**
If the project might still call for the Zoom Meeting SDK, the skill says to prefer the plugin's `choose-zoom-approach` skill first. The remaining questions apply once the project is on a web Video SDK path.

**Second question: who should build the interface?**
The skill describes the UI Toolkit as a pre-built video UI library that renders complete video conferencing experiences with minimal code. In contrast to the raw Video SDK, it spares the developer from building video layouts, controls or participant management.

**Third question: which of these needs describe the project?**

| Need | Skill's recommendation |
|---|---|
| A complete video solution, quickly | UI Toolkit |
| Zoom-like UI consistency | UI Toolkit |
| No wish to build custom video UI | UI Toolkit |
| Standard features such as chat, share and participants | UI Toolkit |
| Complete custom UI control | Raw Video SDK |
| A non-standard video experience | Raw Video SDK |
| Access to raw video/audio data | Raw Video SDK |
| A rendering pipeline of your own | Raw Video SDK |

Consider two teams. One wants a familiar call screen with chat and a participant list as soon as possible, which matches the UI Toolkit rows. The other needs the raw video and audio data for its own renderer, which matches two of the rows that point to the raw Video SDK.